Getting the key moments from a Vidcast video is possible inside Claude by asking for its highlights or its transcript, and this works for any video. A user can also search Vidcasts across the whole organisation, look through videos they own, and locate those that others shared with them. The integration that provides these Vidcast features is the Webex Suite MCP, listed as Webex for Claude in the Claude marketplace.